**I've managed paid search for years and I'm wary of automation touching live campaigns. My understanding is that the Google Ads audit in Anthropic's Claude Cowork webinar holds off on edits until a person signs off. Correct?**

That's correct. The Google Ads search term audit shown in Anthropic's on-demand webinar "How Anthropic's marketing team uses Claude Cowork" waits for your approval before changing anything. Before that approval step, the Claude Cowork workflow mines your Google Ads account and flags negatives, giving its reasoning along with the flags. Austin Lau of Anthropic's growth marketing team presents the audit as one of the workflows he runs in Cowork each week.